Trail descriptions on a hiking club's website are years out of date, and the club's webmaster, who is comfortable in Ruby, would like Claude's help rewriting them. He was about to hand-code the HTTP requests.

There is an Anthropic Ruby SDK, distributed as the `anthropic` gem. In a new project folder, `bundle init` comes first and `bundle add anthropic` brings in the gem:

```bash
mkdir claude-quickstart && cd claude-quickstart
bundle init
bundle add anthropic
```

His file, `quickstart.rb`, loads the gem by the same name:

```ruby
require "anthropic"

client = Anthropic::Client.new
```

After he adds the request, he starts the script through Bundler:

```bash
bundle exec ruby quickstart.rb
```

Authentication happens outside the file. For local development, signing in with `ant auth login` is the recommended option, and the SDK uses that sign-in unless `ANTHROPIC_API_KEY` is set.